Three requests land on Aiko's desk in one week. As an engineering manager, she is asked to get a new settings screen checked before release, to remove a repetitive click-through chore from a colleague's routine, and to map out how a sprawling internal application works.

All three match what Claude's computer use feature is suited for: QA testing, automating repetitive workflows and exploring complex applications. Computer use lets Claude operate a desktop environment directly, taking screenshots, clicking and typing.

The settings screen is a good place to begin. Computer use is particularly valuable for quality assurance testing, where someone has to interact with a user interface and verify that everything works as expected. Aiko gives Claude the checks to run, keeps the session in an isolated environment, and verifies the important results manually afterward.